An automatic expiry of "16 days from now" looks like a tidy way to trim the list of seen record IDs in a ferry operator's security log collector. The reviewer points out a flaw: the countdown keeps running even when the daily job is down.

For Security posture activities from the Claude Platform Compliance API Activity Feed, the cutoff is tied to the daily re-read, the once-a-day pass over a 15-day window. The integration records the start time of each daily re-read that completes. A stored `id` may be deleted only if it was stored more than 16 days before the latest of those recorded starts.

So the cleanup compares the time each `id` was stored with the latest recorded start, not with the current clock. If daily re-reads stop completing, the cutoff stays where it is and the IDs remain available for deduplication.